A connection to api.krea.ai from Claude comes through the Krea connector, which ships inside the Krea plugin on the Claude marketplace. Alongside that connector, the plugin bundles four skills. Three of them carry the krea- prefix (krea-generate, krea-marketing, and krea-motion), and the fourth is called faceless-video.